**An issuer that isn't a web address**

A theater company's stage management agent runs on a self-hosted Claude Managed Agents server that gets gateway tokens through the `oauth_exchange` supplier. The company's callback, which signs the assertions that the server exchanges for tokens, parses `principal.issuer` as a URL. It works for staff and crashes whenever a rehearsal-schedule script opens a session.

`principal` identifies the caller that created the session, and it takes two forms. Staff are single sign-on callers, so `issuer` is that caller's `issuer_url` and `subject` is the caller's subject:

```json
{"issuer": "https://login.example.com/oauth2/default", "subject": "00u1a2b3c4d5e6f7g8h9"}
```

The script uses the server API key, which always produces this value:

```json
{"issuer": "cma", "subject": "server"}
```

The developer checks for `"issuer": "cma"` with `"subject": "server"` before any URL parsing and handles that case on its own branch.